**Q: Why doesn't `/claude-api latency-optimize` ask me to approve the measurement cost at the top, alongside its findings?**

Two reasons set the order. The price depends on your restrictions, so the workflow first collects them through its multiple-choice `AskUserQuestion` call (cost limit, quality drop, latency metric, percentile) and then prices the paid Claude API runs on your answers. The second reason is practical: a spend request printed ahead of that call never gets a reply. So the approval request comes after you've answered, and it ends the turn, leaving the decision with you. Until you say yes, the default holds and nothing billed runs.